**Removed type aliases: `Type::OrSymbol`, `Type::TaggedSymbol` and RBS `type_`**

`Type::OrSymbol` was a Sorbet alias that allowed a `String` as well as a symbol for a one-value `type` field. Claude Ruby SDK v2 (API version `2026-10-21`) removes it, together with `Type::TaggedSymbol`, from the enum modules that were deleted. These fields are typed `Symbol`, so `.new(type: "text")` fails Sorbet's check. Write `:text` or drop the keyword. For RBS users, each affected class loses its `type_` alias, and the field's type is the literal itself, such as `:text`.